"Cancelled Ralph loop (was at iteration N)" is the report that tells a Claude Code user how far a Ralph loop, a repeating loop on one prompt, had got when it was stopped. N is the value of the `iteration:` field in `.claude/ralph-loop.local.md`, which Claude is instructed to read before deleting the file:

```bash
rm .claude/ralph-loop.local.md
```

This read, remove and report sequence applies only when that file exists, and it is set out in the Ralph Loop plugin's cancel-ralph command.